**As the Keycloak admin I've run my own checks on the realm. Are the operator's tests optional before agents from our self-hosted Claude Managed Agents deployment start using it?**

They aren't. Before use, run the tests for accepting workload authorization grants, and that includes the tests that belong to the deployment's operator.

Two of those tests have Keycloak-specific details. In the operator's scope test, the scope to add is `roles`, and it must get `invalid_scope`. The test with another audience is covered by one of the realm's configuration-change tests: change the MCP server's URL in every scope's mapper, have the test agent call a tool, and check that the session's deployment log has `did not accept`. Undo that change afterward and confirm that the same call works.